# Design note: deciding what deserves a sub-agent (Claude Agent SDK workshop)

Anthropic's Agent SDK workshop (`anthropics/agent-sdk-workshop`, written in Python) uses a main agent that acts as orchestrator and hands tasks to sub-agents, which are specialists with their own system prompts. Six of them already exist in the shared library at `02-breakouts/_shared/subagent_library.py`. A seventh belongs in that file when you want a specialist that the existing six do not include.

**Where to draw the line.** The workshop suggests thinking like a manager. Go through the work and ask which parts you would give to a specialist employee and which you would do yourself. The parts you would hand over mark the sub-agent boundary.

**How wide the role should be.** A sub-agent works best with one focused responsibility. "Researcher" and "fact-checker" are good roles because each names a single job. An "assistant that does everything" is a bad role, since such a sub-agent is merely a second main agent.

**How the boundary reaches the main agent.** Each sub-agent is defined by an `AgentDefinition`, and its `description` field is what tells the main agent when to delegate. The reader of that field is the orchestrator, so the text takes the orchestrator's point of view. The workshop's translator shows the pattern:

```python
description=(
    "Translates text between languages. Use when you need to "
    "present content in a different language than the source."
),
```

The first sentence states the one job the translator does. In the second, "you" refers to the main agent, and the sentence names the situation in which it should pass the work along.